# Design note: the startup time limit in an Agent SDK application

An Agent SDK application launches Claude Code as a subprocess and waits a limited time for it to report that it's ready. This note covers applications that call `startup()` and run into that limit.

## Recognizing the failure

In an Agent SDK application, the error gives the limit and then Claude Code's report:

```text
Subprocess initialization did not complete within 60000ms. Claude Code did not answer the initialize request and reported no SessionStart or Setup hook running. Slow plugins, MCP servers, hooks that Claude Code does not report, disks or network can each cause this.
```

The VS Code extension's logs and sign-in screen use the same opening words. A VS Code conversation says `Claude Code didn’t finish starting in time`, or `Claude Code did not finish starting` in extension v2.1.304 through v2.1.335.

## Choosing `initializeTimeoutMs`

Two settings are sound. An explicit `initializeTimeoutMs` has to be long enough for the entire start. Leaving it unset keeps up to 10 minutes of reported hook time from counting against the limit.

## Handling slow hooks

When the message names unfinished SessionStart or Setup hooks, measure their run time first. The remedies are a faster hook, a lower `timeout` field on a non-async hook, or removing the hook.

## Checking the SDK version

TypeScript Agent SDK releases before v0.3.304, like VS Code extension releases before v2.1.304, charged all hook time to the limit. At the default limit, their message contained `Subprocess initialization did not complete within 60000ms — check authentication and network connectivity`. That wording calls for updating the SDK or the extension.